Who gets told by email when a customer-owned storage bucket on Claude Platform fails or recovers? The recipients are chosen by role: members allowed to manage encryption keys, with `admin` as one example. The emails don't depend on a key existing, so an organization without one can still receive them. Anthropic usually sends them in addition to the organization webhook events (beta) for buckets, `external_storage.failed` and `external_storage.recovered`.